**We run a small chat app on Claude Haiku 5.5 with a single account. I heard thinking blocks are locked to accounts now. Do we need to do anything about that?**

For a single-account app, no. Claude Haiku 5.5 thinking blocks, the `thinking` content blocks in its responses, work only in the account that produced them or in one linked to it. That limit matters only when an application stores conversations and replays them through a different account. Saving chats and resuming them through the same account falls outside it.

A separate Haiku 5.5 rule does apply to you if you send thinking blocks back: changing earlier turns invalidates them. Keep those conversations append-only, meaning you add new turns at the end and leave previous ones as they were.